**Using Claude's colors, fonts and radii in a widget's stylesheet**

To give an MCP App widget the same text color, font and corner radius as the surrounding Claude conversation, its stylesheet can point straight at the values Claude supplies. Claude sends them as CSS custom properties in `hostContext.styles.variables`, in families such as `--color-text-*`, `--font-*` and `--border-radius-*`. After they have been written onto `:root`, for example by `applyHostStyleVariables(variables)` from the TypeScript package `@modelcontextprotocol/ext-apps`, any rule can reference one directly through `var()`. Fallbacks keep the widget readable outside a host.

```css
body {
  font-family: var(--font-sans, system-ui, sans-serif);
}
```